An esports-statistics site routes work by difficulty: light file checks go to a Haiku model, routine scripts to Sonnet, and tricky debugging to Opus. The developer needs to know which model IDs in each tier can request shell commands. The feature is the Claude API's bash tool (`bash_20250124`), where Claude names a command and the application runs it, and it is supported in all three families.

For the Haiku tier, the options are `claude-haiku-5-5` and `claude-haiku-4-5-20251001`. For Sonnet, they are `claude-sonnet-5-6`, `claude-sonnet-5-5`, `claude-sonnet-5` and `claude-sonnet-4-6`. For Opus, they are `claude-opus-5-6`, `claude-opus-5-5`, `claude-opus-5`, `claude-opus-4-8`, `claude-opus-4-7`, `claude-opus-4-6` and `claude-opus-4-5-20251101`. The router can change the `model` value per task and keep the same entry, `{"type": "bash_20250124", "name": "bash"}`, in `tools`.